Moments after a coffee roaster's agent removes a discontinued roast profile, the developer opens the Console and finds the file still listed. She concludes that her Go worker never deletes anything, since she set no option for it.

The conclusion is wrong on both counts. In a self-hosted Claude Managed Agents (beta) sandbox, `EnvironmentWorker` syncs memory stores, the Anthropic-held files copied in for a session. Delete propagation defaults to `"enabled"`, and in that mode a local removal reaches the store only once a later sync confirms that the file is still gone. A delay is expected.

In Go, the default is the field's zero value, `environments.MemorySyncDeletionsEnabled`. These two option sets therefore both propagate deletes:

```go
environments.EnvironmentWorkerOptions{Workdir: "/workspace"}

environments.EnvironmentWorkerOptions{
    Workdir:             "/workspace",
    MemorySyncDeletions: environments.MemorySyncDeletionsEnabled,
}
```

Keeping the store's files requires choosing the log-only or disabled value explicitly.